Skills in Claude Code keep context use low because only each skill's name and description are loaded at the start. The full instructions wait until a request matches, so skills don't fill up the context window. A skill containing your PR review checklist stays out of context while you debug and loads once you actually ask for a review.